`input_schema` is the key under which a Claude API tool definition describes the tool's inputs. Its value is a JSON Schema object made of `"type": "object"`, a `properties` map with one entry per parameter, and a `required` array naming the mandatory parameters. The tool is incomplete without a `name` and a `description` beside it.

```json
{
  "name": "write_file",
  "description": "Write text to a file",
  "input_schema": {
    "type": "object",
    "properties": {
      "path": {"type": "string"},
      "contents": {"type": "string", "description": "Full file contents"}
    },
    "required": ["path", "contents"]
  }
}
```